The organization ceiling (the monthly total that the budget owner holds) and the surfaces a group actually has access to together limit how spend caps can be sized in Claude Enterprise. Within those bounds, past usage, or sizing guidance from an account team where there is one, supplies a starting figure. That figure is dated when set and later adjusted to the organization's usage; it is never meant as a goal. This is how the light, standard and power consumption tiers get their numbers.